Only six people in Marco's finance department use the reconciliation skill, and he is tempted to retire it. Those six insist they run it constantly. Headcount cannot settle that; he needs the number of runs.

In the Claude API's Get Skill Usage response, `invocation_count` is the total number of times a skill was invoked, the true number of uses, whereas `distinct_user_count` is the number of users. It is the skill analog of the plugin `invocation_count`. The endpoint requires a Claude Enterprise plan and an API key with the `read:analytics` scope. A date range (rollup mode) returns the window's sum directly:

```http
GET /v1/organizations/analytics/skills?starting_date=2026-02-01&ending_date=2026-03-01&order_by=invocation_count
```

Ordering by a metric defaults to descending, so the busiest skills come first. If `invocation_count` is null, invocation reporting is not enabled for the organization; null does not mean zero uses.